`BetaUserProfilePrograms` is the object in the Claude API's beta User Profiles API that gives a user profile's standing in each program. A user profile is a platform's registration of an end customer. A program, in this API, is a set of capabilities or exemptions that Anthropic approves for the entity the profile represents. Anthropic may add programs, and a caller that finds a key it does not recognize in the object should ignore it.